Every Monday, someone at a podcast transcription startup downloads Anthropic's full list of flagged cases and compares it by eye with last week's copy. A team has only 7 calendar days to notice, investigate, and respond to a case, so a weekly check can use up most of that window.

The Safety Cases API, a beta part of the Compliance API, suits a regular polling job that asks only for what changed. On the first run, the job sends no `updated_at[gte]` filter. It then saves the largest `updated_at` value among the Safety Cases it read and sends that timestamp as `updated_at[gte]` on the next run. The response contains the Safety Cases that opened, closed, or got a Safety Notice (a message from Anthropic) since that time. Running the job regularly lets the team respond promptly.